**`"cache_control": {"type": "ephemeral"}` in a conversation request body**

`"cache_control": {"type": "ephemeral"}` sets an explicit prompt cache breakpoint on a block. A multi-turn Claude Messages API request uses it on the long system prompt's text block and on the last text block of the latest user message, leaving earlier turns unmarked.

```json
{
  "model": "claude-opus-5-6",
  "max_tokens": 1024,
  "system": [
    { "type": "text", "text": "...long system prompt", "cache_control": { "type": "ephemeral" } }
  ],
  "messages": [
    { "role": "user", "content": [{ "type": "text", "text": "Hello, can you tell me more about the solar system?" }] },
    { "role": "assistant", "content": "Certainly! It consists of eight planets..." },
    {
      "role": "user",
      "content": [
        { "type": "text", "text": "Good to know." },
        { "type": "text", "text": "Tell me more about Mars.", "cache_control": { "type": "ephemeral" } }
      ]
    }
  ]
}
```